**Q: I've allowed every Anthropic service account for our EFS bucket on Google Cloud. Is the allowlist done, or is there something on our side too?**

One account remains, and it's yours. When domain-restricted sharing is on (the Google Cloud setting that limits IAM grants to your organization's members), customer-owned storage for Enterprise Frontier Safeguards (EFS, in beta) also needs your project's Cloud Storage service agent allowed. That agent uses the key that encrypts the bucket. Its address has this form:

```text
service-123456789012@gs-project-accounts.iam.gserviceaccount.com
```

Replace `123456789012` with your Google Cloud project's number. As with Anthropic's seven accounts, write `serviceAccount:` before the address in the policy, and include it when you change the constraints that apply to this project.